`/campaign-plan`, a command of Anthropic's Marketing plugin, generates a full campaign brief with objectives, channels, a content calendar and success metrics. The plugin's README shows it used this way:

```
> /campaign-plan
Goal: Drive 500 signups for our new product launch
Audience: Technical decision-makers at enterprise companies
Timeline: 6 weeks
Budget range: $20,000-$30,000
```

The brief produced in that example covers objectives, audience segmentation, key messages, channel strategy, a week-by-week content calendar and KPIs (key performance indicators) to track.